**Q: One of our claude.ai projects shows an `amount` of "86400.000000" for the month. Did we really spend $86,400?**

You spent $864.00 USD. Cost reports by project and project tag from the Usage and Cost Analytics API (beta, Claude Enterprise) express amounts as decimal strings in cents, so divide by 100 to get dollars. Both amounts in a row's `cost` object follow this format:

```json
{
  "currency": "USD",
  "amount": "86400.000000",
  "list_amount": "96000.000000",
  "requests": 3120
}
```

In this row, `amount` is $864.00 and `list_amount` is $960.00. Because the values are strings, convert them to a numeric type before you add rows together.